**I own our self-serve Claude Enterprise account and usage just halted mid-afternoon. What do I click to get people working again?**

Go to Organization settings > Usage. A self-serve Enterprise plan stops for one of two reasons, and each has its own remedy there. If the shared credit balance ran out, purchase additional credits. If a spend limit (a cap on spending for the organization or for one user) was reached, raise that limit. Check which case applies, because a user who has hit a limit stays blocked even when credits remain. Owners, Primary Owners, and custom roles with the Billing permission set to "Can manage" can take either action.